Longer transcripts, tasks that divide less cleanly, or a different escalation rate can each move a Claude workload's cost and score away from a published benchmark figure. Time moves the figures as well, since models and prices change after a test is run at the list prices of its day. Anthropic's numbers on balancing cost and intelligence are subject to all of these effects, so a developer should measure both cost and quality on their own workload.